An error handler in a aquarium's exhibit-signage generator treats every 400 as a malformed request and pages the on-call developer. Tonight it fired while the team was asking Anthropic to forget a detached Amazon S3 bucket.

This 400 is expected. Under Enterprise Frontier Safeguards (EFS, in beta), an External Storage is Anthropic's record of a customer-owned bucket. When the bucket's status is `draining`, the first Admin API delete call on that record comes back as a 400 with `external_storage_in_use`.

The handler should respond by getting the External Storage and branching on `status.removal_started`:

- `false`: read the error's message, which says what to do.
- `true`: the removal can no longer be undone. Send the delete again every few minutes until it succeeds.

The bucket and Anthropic's access to it stay in place until the delete finishes.